**Ruby SDK: getting Claude Opus 4.6-style reasoning summaries from Claude Opus 5.6**

*We show users a short account of the model's reasoning. It arrived without extra settings before. What do I set now?*

Claude Opus 4.6, 4.5 and 4.1 summarize their reasoning by default when thinking is on. Claude Opus 5.6 returns empty `thinking` blocks unless you ask for summaries.

Ask through the `display` field of `thinking`, spelled `display_` in Ruby and `Display` in C# and Go. As JSON, the `thinking` value is:

```json
{ "type": "adaptive", "display": "summarized" }
```

Expect more than reasoning in the result. The `"summarized"` value mixes reasoning summaries with summaries of progress updates, which are the passages between tool calls longer than a sentence or two. Use them for display only, as they aren't the model's original wording.